**Q: As I understand it, the Claude Security scan in GitHub Actions uses git strictly for reading. Correct?**

Correct. The plugin's ci-review skill, which its GitHub Action runs, writes nothing through git. It also fixes how the read commands are spelled: plainly, from the repository root, with no `-C` and no variables set in front. The skill gives two reasons. The job's environment already carries git's settings, and Claude Code may refuse any other spelling. Where another text shows git with leading variables or `-C`, Claude types the plain form instead.

Listing files and reading one at a revision use these commands:

```
git ls-files
git show <rev>:<path>
```

The skill rules out `ls-tree` for this.